The Cyber Verification Program is compatible with Enterprise Frontier Safeguards (EFS), Anthropic's beta that gives eligible organizations Zero Data Retention on Claude's most capable models. That compatibility is limited to some platforms. An organization on EFS should confirm that the platform where it uses Claude is one of them before planning to combine the two.